**It worked on the author's laptop**

Owen, a consultant, shares agent instructions that call `npx eslint@9 --fix .`. A client tries them on a machine without Node.js, the step fails, and nothing in the instructions explains what was missing.

Owen's instructions are an Agent Skill, and a skill should not assume that the agent's environment has the tools it depends on. The fix is to state prerequisites in `SKILL.md`, the skill's instructions file, with a plain line such as:

```markdown
Requires Node.js 18+
```

Requirements at the level of the runtime have a dedicated place as well: the `compatibility` field in the skill's frontmatter.

Python skills need the same care. Neither `uvx` nor `pipx` is bundled with Python, and each requires a separate install, so a skill that calls one of them should say so.